**Worked example: a developer's Code sessions in the Claude Desktop migration to Claude Enterprise**

Alice used Claude Desktop through her company's cloud provider and now signs in to Claude Enterprise on the same computer. What happens to her Code work depends mostly on which folders Claude Code on this computer trusts.

**A session in a trusted local folder** migrates automatically.

**A session in an untrusted local folder** waits for her. She trusts the folder and then adds the session in **Settings > Privacy > Import**.

**Two scheduled Code tasks** go separate ways. The one in a trusted folder arrives on or off, just as she left it. The one in a folder Claude Code doesn't trust is not migrated. Separately, some scheduled tasks in the Claude tab can move to the cloud after migrating.

**A session on an SSH host in `/home/alice/work/repo`** is matched to `~/work/repo` in her local home folder. It migrates only if Claude Code trusts that local folder, and the result is a session on this computer rather than on the host. Trust isn't always enough. If Alice uses a Mac, this session never migrates, because its host folder is under `/home`. On any computer, a session where she continued an earlier host conversation with `/resume` never migrates, and neither does a session forked from it. Those left behind stay in the old cloud-provider app's data and on the host.

Her migrated sessions remain on the computer and don't sync to claude.ai. When she continues one, its content is sent to Anthropic.